**Review: turning off Auto mode in the Enterprise Admin Console**

*Proposed change:* switch off **Allow Auto mode** for Claude Code. The developers' computers keep managed settings that contain this rule:

```json
{
  "permissions": {
    "allow": ["Bash"]
  }
}
```

**Comment 1: the local rule stays active.** In Claude Code 2.1.337 and later, `permissions.allow` from the computer applies alongside the console settings for a signed-in developer. So do `permissions.deny`, `permissions.ask`, `deniedModels`, `deniedMcpServers`, `disabledMcpjsonServers`, `sandbox.network.deniedDomains`, `sandbox.filesystem.denyRead`, `sandbox.filesystem.denyWrite`, blocked marketplaces, and Auto mode's deny rules. The console can't delete the `Bash` rule.

**Comment 2: this change removes a check.** In Auto mode and in plan mode, Auto mode's check skips a broad allow rule such as `Bash` and examines every command itself. Turning off **Allow Auto mode**, or setting `permissions.disableAutoMode` in the console's JSON, ends that check. The broad rule then lets Claude Code run commands without asking.

**Comment 3: add an ask rule.** Claude Code applies deny and ask rules ahead of allow rules, regardless of which set of settings each came from. This entry in the console's JSON makes Claude Code ask again:

```json
{
  "permissions": {
    "ask": ["Bash"]
  }
}
```

**Comment 4: restrict-only switches need no such pairing.** For `permissions.disableBypassPermissionsMode`, `allowManagedHooksOnly`, `sandbox.enabled`, and similar switches that can only restrict, Claude Code takes the stricter value when the computer and the console disagree.

*Verdict:* approve once the ask rule ships with the change.